**How do I get those tiny in-line trend charts in a spreadsheet from Claude? Is there a trick?**

Those are called sparklines, and the trick is to mention `xlsxwriter` in your prompt. Some advanced file features depend on Claude using software packages, which work like specialized tool kits. For spreadsheet files, naming the Python package `xlsxwriter` enables sparklines, and it also opens up advanced conditional formatting and sophisticated chart styling. One sentence at the end of your request does it, such as: "You may need to write a Python script using xlsxwriter for the sparklines and other advanced features." Afterward, download and open the file to see them, because small trend charts aren't visible in the chat preview.